The Code w/ Claude Tokyo session listed at claude.com/code-with-claude/session/tyo-ext-evals-for-taste covered an evaluation (eval) system, according to its session description. That system was rubric-driven and replayable, and it was built from real user projects. The description credits it with producing five kinds of signals: quality, cost, latency, error and token. It says these signals were available in under 6 hours per model change.